**One of our FP&A managers built a great Claude skill for variance reports. How does something like that reach the whole department?**

The usual path is a four-step "skill flywheel":

1. **Build:** an expert, like your manager, builds the skill (instructions that tell Claude how to do a task) and shares it with teammates.
2. **Vet:** a few analysts test it to confirm it is effective and safe.
3. **Promote:** the finance champion, the department's adoption lead, adds it to the Finance team plugin, an installable bundle that gets it to every finance teammate.
4. **Spread:** the department grows a library of vetted skills, such as journal entries from Accounting and daily cash management from Treasury, each screened and approved by a department champion or admin.